A developer at a veterinary clinic has a function that returns open appointment slots and wants Claude to be able to ask for it. What he lacks is the format for telling Claude that the function exists. On the Claude API, a tool is declared as a JSON schema with three parts: a `name`, a `description` and an `input_schema` that lists the inputs. Tools travel in the request body as a `tools` array. In TypeScript, with `client` as his SDK client:

```typescript
const tools = [
  {
    name: "get_open_slots",
    description: "List the open appointment slots at the clinic for a given date.",
    input_schema: {
      type: "object",
      properties: {
        date: { type: "string", description: "The date to check" }
      },
      required: ["date"]
    }
  }
];

const response = await client.messages.create({
  model: "claude-sonnet-5",
  max_tokens: 1024,
  messages: [{ role: "user", content: "Any openings on Friday?" }],
  tools,
});
```

His own code still runs the function when Claude requests it.